**A history entry with no text and no path**

While browsing an event-planning agent's note history, Noor finds one entry whose text and file path are both blank. Her first guess is that the agent wiped it.

In Managed Agents memory stores on Amazon Bedrock (beta), a `null` path on a memory version (the record of one change) comes from redaction, which also makes `content` `null`. Two fields returned by List Memory Versions describe it. `redacted_at` says when the version was redacted, and `redacted_by` names the caller that redacted it. Both are `null` unless the version has been redacted.

The agent can be ruled out, because no memory tool redacts and `redacted_by` is never a session. It is a person who signed in through an identity provider, an IAM role, an IAM user or the root user of an AWS account.